**Third-party data flows that the BAA leaves out**

Anthropic's Business Associate Agreement (BAA) does not cover data sent to third parties through certain Claude Enterprise features, even though those features can be used. When administrators enable them, making sure the workforce complies with applicable legal obligations becomes the administrators' responsibility. Two features under this rule are Enterprise Search ("Ask Your Org") and MCPs / Connectors.